**I don't know where users keep their files. Should I still deploy the folder list?**

*People have work scattered everywhere and I can't inventory it before our Claude Desktop move to Claude Enterprise. What do I do with `allowedWorkspaceFolders`?*

Leave it out of the policy or profile for now. The same advice applies if the work is in folders you don't intend to list. While the key is absent, Claude Enterprise limits no folders, and the command sandbox in Code sessions isn't turned on.

Add the key to each computer once its users have finished migrating. After that, sessions running on that computer open without unlisted folders, so have users move such work into a listed folder and attach it before you add the key.